# Questions and Answers: Versions, Updates and Rejoins in Zoom Video SDK for Unity

The answers below come from the Video SDK Unity 5-Minute Preflight Runbook, a checklist in the partner-built Zoom plugin in Anthropic's knowledge-work-plugins repository.

**Can the SDK and API names in a Unity project be assumed to stay the same?**
No. The runbook warns that these names can drift by version. Its advice is to validate the current names against the docs or raw docs before release.

**Where are those docs?**
For official docs, the runbook lists https://developers.zoom.us/docs/video-sdk/unity/ and https://marketplacefront.zoom.us/sdk/custom/unity/index.html. For raw docs, it lists `tools/zoom-crawler/raw-docs/developers.zoom.us/docs/video-sdk/unity/` and `tools/zoom-crawler/raw-docs/marketplacefront.zoom.us/sdk/video-sdk/unity/`.

**What should happen before a deployment update?**
SDK version compatibility should be re-checked. This item sits in the runbook's step on cleanup and upgrade posture.

**The app started behaving inconsistently after an update. What is the likely cause?**
The runbook's fast decision tree, which maps symptoms to causes, links this symptom to a mismatch between the wrapper version and the native SDK version.

**What does cleanup involve when a session finishes?**
The app leaves or ends the session and releases its helper and client resources. It also removes its event listeners.

**Why remove the listeners?**
The runbook's stated reason is to avoid duplicate callbacks on rejoin.

**How many version-related items does the runbook contain?**
Three: validating names before release, re-checking compatibility before deployment updates, and suspecting a wrapper/native SDK mismatch when behavior turns inconsistent after an update.